**Scripts listed in applying-brand-guidelines**

The `SKILL.md` of `applying-brand-guidelines`, an example skill in Anthropic's claude-cookbooks repository, names two Python scripts under its "Scripts" heading. The first, `apply_brand.py`, is described as automatically applying brand formatting to documents. The second, `validate_brand.py`, is described as checking documents for brand compliance. The entries read:

```markdown
- `apply_brand.py`: Automatically applies brand formatting to documents
- `validate_brand.py`: Checks documents for brand compliance
```